**Q: Didn't Anthropic pitch the Claude.ai analysis tool for server logs and finance dashboards too?**

It did. Both appear among the example uses in Anthropic's October 24, 2024 announcement of the analysis tool, the Claude.ai feature that let Claude write and run JavaScript code. For engineers, the example was uploading performance logs from various servers so that Claude identifies areas for better resource utilization. For finance teams, it was uploading monthly financial data so that Claude creates a financial dashboard, one meant to convey key trends and inform decision making. Anthropic offered these as illustrations of how the tool could expand capabilities across teams.